`GET /v1/compliance/apps/sessions/local/{session_id}/messages` is the one local session endpoint in the Compliance API that returns a transcript: the prompts, responses, tool calls and tool results of a conversation run on a Claude Enterprise user's machine. Its two siblings return metadata. `GET /v1/compliance/apps/sessions/local` lists sessions, and `GET /v1/compliance/apps/sessions/local/{session_id}` retrieves a single one. The Compliance Access Key needs the `read:compliance_user_data` scope for each of the three calls.